A business analyst at an insurer has an afternoon to check the rules extracted from an old claims system and wants the doubtful ones first. With the Code Modernization plugin's early-access live progress pane running in Claude Code, this command opens a deck of business-rule cards:

```
/modernize-review-pane [flagged|p0|all] [filter]
```

The default, `flagged`, selects the P0 rules that have a defect, an SME (subject-matter expert) note, or less than High confidence, so typing the command bare gives the analyst that short list. The optional filter narrows the deck further by matching an id, a domain, a title or a cited file. This command should not be confused with `/code-modernization:modernize-review`, the plugin's own command, which asks its questions in pop-ups and works without the pane.